`cms-catalog` is a fetch kind in the anthropics/healthcare fraud-detection skill, used for datasets listed in the data.cms.gov catalog. Its rule in the skill's reference guide is to never hardcode the download URL. Instead, the URL is resolved from `https://data.cms.gov/data.json` by matching the dataset title with a regex and taking the latest CSV `distribution`. The guide's reason is that the catalog always carries the current release path, even after CMS rotates the GUID.